On each turn, a pottery-glaze advisor marks the newest message as a prompt-cache breakpoint in its Claude API request:

```json
messages[-1].content[-1].cache_control = {"type": "ephemeral"}
```

Comparing two logged requests, the developer notices that an old message carried the marker a moment ago and no longer does. Prompt caching needs byte-identical prefixes, so this looks like the bug, and the developer starts writing code to keep the marker still.

That code isn't needed. A `cache_control` marker that moves from one request to the next shows up in every payload diff, yet it never causes a miss: blocks that were marked earlier are still cache hits. Delete the markers from both payloads before diffing so that they stop drawing attention, then look for the first real difference in the part that the two requests share.